Spring PetClinic (7 services) was the subject of a Spring Boot 2.6 to 3.3 trial of Anthropic's code-modernization plugin for Claude Code. The delta catalog, the plugin's list of what the newer version breaks in this code, named 59 `javax` imports in 10 files to move, a request that answered 200 on 2.6 and 400 on 3.3 (verified by running both), a Hibernate 6 identifier check that came out safe, and a monitoring endpoint that Boot 3 dropped. The pilot stopped at the plan gate because the approved plan named a different first service, and the command enforced the plan.